The lifecycle rules in the Enterprise Frontier Safeguards (EFS) CloudFormation storage template have to stay as written. If the S3 bucket is missing one of the required rules, or gains an extra expiry rule, it fails "Test setup" or a later check. The same hands-off rule covers the bucket configuration, the bucket policy, the KMS key's policy, the IAM roles and the role policies after deployment. Setting `ReviewExpiryDays`, the number of days before review files expire, is the only exception.